**What exactly do I register in the identity provider so the self-hosted Claude Managed Agents console can sign people in?**

Make two changes to the application that you registered for the terminal login, because the console signs people in through that application. For a server at `https://cma.example.com`:

- **Redirect URI:** add the server's HTTPS address as a second redirect URI, with a trailing slash: `https://cma.example.com/`.
- **CORS:** allow the origin `https://cma.example.com` for cross-origin requests.

The two values differ by one character. The redirect URI ends in a slash, and the origin doesn't. Replace the example hostname with your server's own HTTPS address, then open the console and sign in to check the setup.